A video-editing studio wrote its own permissions service to decide what freelancers can do with the studio's agents, replacing the built-in roles of self-hosted Claude Managed Agents. The developer plans to upgrade the servers to 0.20.0 tonight and adjust the rules later, reasoning that anything broken will show up as an error.

The danger is that nothing may show up. Release 0.20.0 renames some of the actions that such an authorization service (also called a policy engine) allows or denies, and it splits others into narrower actions. Rules written for the old names can silently grant more access than intended:

- A rule that denies an old action name doesn't deny the new one.
- Rules that match by pattern need review. Allowing every `list` action lets people read each other's memories in 0.20.0.

To keep access the same, he must update the service first and upgrade the servers afterward.